**Looking for a top-level permissions field**

*I can't find a `permissions` parameter on the agent. Where does the approval setting go? I'm in Go, but most samples I see are Python.*

It sits inside the tool configuration. Claude Managed Agents (beta) keeps permission policies in the agent's `tools` array, set when you create the agent and changeable later by updating it. A policy for a whole toolset goes on that toolset's entry. The names vary by SDK:

| SDK | Tools array | Toolset-wide policy |
| --- | --- | --- |
| Python | `tools` | `default_config.permission_policy` |
| Java, PHP | `tools` | `defaultConfig.permissionPolicy` |
| C#, Go | `Tools` | `DefaultConfig.PermissionPolicy` |

In Go, look for `Tools` on the agent and `DefaultConfig.PermissionPolicy` on the toolset entry. Later updates to the agent apply only to sessions created afterward.